Chronograph GP, the Claude marketplace plugin for private capital general partner teams, includes six agents. They are `chronograph-budget-vs-actuals-variance`, `chronograph-fund-quarterly-review-pack`, `chronograph-gp-analyst`, `chronograph-markup-markdown-brief`, `chronograph-portfolio-company-one-pager` and `chronograph-tvpi-attribution-by-company`. The listing describes `chronograph-gp-analyst` as an end-to-end orchestrator, while each of the other five agents is named for the report or analysis that it produces from portfolio data.